Finding out whether an upload was stored is a troubleshooting procedure of the Claude Platform Plugins API for Create a plugin and Create a version. It has three triggers: the upload returned a `5xx`, its response was lost, or it returned an error that might follow your own retry. In each case, the procedure establishes what the first attempt stored. One `5xx` needs no such check: a `503` with `error_code: "registration_pending"` already means that the files were stored.